**`-32603` "Internal server error" on overlapping MCP requests**

A request that fails with `-32603` "Internal server error" because it reached the server while an earlier one was still being served is what happens when an MCP TypeScript SDK v2 factory returns one shared instance. Only the handler's `onerror` option receives the cause. Testing by hand does not reveal the problem, nor does the self-check script, as both issue their requests one at a time and so succeed. The mcp-builder skill's v2 guide states the rule that avoids this failure: each call to the `createServer()` factory must build and return a new `McpServer`.